**LZ Virtual Mail Tools Compared by Purpose**

LegalZoom Virtual Mail digitizes business and personal postal mail. Its Claude Marketplace listing, LZ Virtual Mail, carries the tagline "Manage your physical mail from anywhere" and lets users find, understand and manage that mail in Claude. The listing names its tools, the operations that the connection makes available, and most of them fall into three groups.

The first group retrieves mail items. Its names begin with `get_` or `list_` and refer to the items themselves:

```
list_mail_items
get_mail_item
get_mail_item_text
get_mail_item_pdf_url
get_mail_item_envelope_image_url
get_mail_item_history
```

The second group organizes mail and changes its state. These names start with action verbs such as apply, create, delete, move, mark and cancel:

```
apply_mail_items_tags
create_mail_item_tag
delete_mail_item_tags
move_mail_items
mark_mail_items_read
mark_mail_items_unread
cancel_mail_items_scan
cancel_mail_items_shred
```

The third group covers account, mailbox and reference information rather than individual pieces of mail:

```
get_current_user
get_inbox_overview
get_field_reference
list_inboxes
list_folders
list_recipients
list_tags
ping
```

Tags show how the groups differ. The name `list_tags` belongs with mailbox information, whereas `create_mail_item_tag`, `apply_mail_items_tags` and `delete_mail_item_tags` belong with the tools that organize mail. Folders appear in the information group through `list_folders`. The first and third groups share the `get_` and `list_` prefixes, so the noun in the name is the better guide: text, PDF URL, envelope image URL and history concern a mail item, while user, inboxes, folders, recipients and tags concern the account and mailbox around it.